Setup is finished for a public aquarium's feeding-schedule tool: the Java code has an agent, an environment and a vault. What remains is a button that starts the agent on the tool's one GitHub project. In Claude Managed Agents, a run of an agent is a session, and a single call in the Java SDK's beta namespace creates it with the repository mounted:

```java
var session = client.beta().sessions().create(SessionCreateParams.builder()
    .agent(agent.id())
    .environmentId(environment.id())
    .asyncTools(BetaManagedAgentsSessionAsyncToolsEnabledParams.builder().build())
    .addVaultId(vault.id())
    .addResource(BetaManagedAgentsGitHubRepositoryResourceParams.builder()
        .url("https://github.com/org/repo")
        .mountPath("/workspace/repo")
        .authorizationToken("ghp_your_github_token")
        .build())
    .build());
```

`.addVaultId(...)` attaches the vault holding the GitHub MCP credential, and `.addResource(...)` describes the repository by URL, mount path and token. The button handler reuses the stored agent ID. Agents are persistent, so `agents().create` belongs in setup and stays out of the request path.